# Certain and possible omissions of MCP tool images

The MCP connector, a beta feature of the Claude Messages API, calls tools on remote Model Context Protocol (MCP) servers. A tool may answer with a picture, and the beta header `mcp-client-2026-11-21` lets that picture through to Claude and into the response. The header is necessary but not sufficient, and the reasons for omission divide into two classes.

The first class is closed and certain. An image is withheld every time when:

1. `mcp-client-2026-11-21` is missing from the request.
2. The tool reports an error.
3. The model is Claude Mythos Preview, or a Claude 4.7 or earlier model.
4. The request targets a Microsoft Foundry deployment hosted on Azure.

The second class is open and conditional. Its cases are examples of where an image *can* be withheld, and the list is not exhaustive. Several concern the image itself: animation, a very small size, or a format outside JPEG, PNG, GIF and WebP. Images that are too large or too numerous also belong here. Other entries concern features on the request and settings of the organization or workspace.

The distinction shapes how code is written. Three of the four certain cases (header, model, deployment) can be ruled out before sending. The open class cannot be fully ruled out, so a program has to handle an absent image at read time.

An omission does not stop the response. In the position where the image would have been, both Claude and the developer receive a `text` block saying that an image was left out. Its wording is subject to change, so a string comparison is unreliable. The dependable test is the block's `type`: read `source` only after confirming that the value is `image`.